**Q: Tuning an agent that runs for hours on Claude. I want only my style guide cached, and quicker first tokens late in the conversation. Same feature?**

These are two features. For precise caching, use explicit cache breakpoints: place `cache_control` on individual content blocks to choose exactly what prompt caching stores. Prompt caching reuses a cached prompt prefix from a recent request to reduce processing time and cost.

For the latency goal, look at message threads in the Messages API. They give long-running agents a faster time to first token, especially in long conversations, because each request sends only the new messages.